A snapshot test for an airline's conversation-digest emails passes one day and fails the next, because two neighboring messages swap places. The code sorts each cloud Claude conversation by timestamp before formatting it.

That sort is the bug. In a remote session transcript from the Compliance API, a Claude Enterprise feature, each message's `created_at` is a commit timestamp. Consecutive messages can carry the same value, or values that are slightly inverted. The sequence to preserve is the order in which the endpoint returns the messages, so the fix is to delete the sort.

By default the messages arrive oldest first. A digest that leads with the newest messages should ask the API to reverse them with `order=desc`:

```bash
curl --fail-with-body -sS -G \
  "https://api.anthropic.com/v1/compliance/apps/sessions/remote/cse_01WpQrStUvXyZaBcDeFgHjK6/messages" \
  -H "x-api-key: $ANTHROPIC_COMPLIANCE_ACCESS_KEY" \
  -H "anthropic-version: 2026-10-21" \
  --data-urlencode "order=desc"
```